`agent.message` events carry the agent's response text in Claude Managed Agents (beta). They are buffered: each one is emitted only after the model request that produced it has completed. A client that listens for `agent.message` alone therefore sees text once a request finishes. Rendering the text while the model is still generating it takes a separate capability, previewing responses with event deltas.